# How to Go From a New Machine to a First Image With the QuickDesign CLI

These steps set up `@quickdesign/cli`, the terminal interface for QuickDesign, through npm. Node.js 18.17 or later must already be present.

**1. Install the binary.**

```bash
npm install -g @quickdesign/cli
```

To try it once without a global install, run `npx -y @quickdesign/cli init` instead.

**2. Bootstrap by hand.** Nothing runs `init` for you after the install. The project leaves it manual because an automatic run would break CI or scripted installs and would alter `~/.claude/skills/` without your consent. Run it once, the first time you use the CLI on this machine:

```bash
quickdesign init
```

Three steps follow, and each can be skipped independently. The doctor step looks for `ffmpeg` and `ffprobe`, which multi-segment video pipelines need; when they are missing it warns and prints install hints, and it never blocks. The skill step copies the bundled Claude Code skill into `~/.claude/skills/quickdesign/` and will not overwrite existing files unless `--force` is passed. The login step opens a browser handshake and falls back to pasting in the terminal.

**3. Confirm the login.**

```bash
quickdesign whoami
```

**4. Generate an image and save it.**

```bash
quickdesign image generate \
  --prompt "studio photo of a silver bracelet on white background" \
  --model nano-banana-2 --wait -o ./bracelet.jpg
```

The studio shot is written to `./bracelet.jpg`.

**5. Move on to video.** Clips come from `quickdesign video generate`. For Seedance 2.0 reference-to-video, pass `--provider seedance`, repeat `--reference-image` once per image, name the images in the prompt as `@Image1` and `@Image2`, and add options such as `--aspect-ratio 9:16 --duration 5 --wait -o ./catwalk.mp4`.